**Q: In Claude Code, should I kick off `hillclimb` or `cost-optimize` first?**

Start with `cost-optimize`. Both commands belong to the Claude API skill. The first profiles where your tokens go and applies the cost levers in order, caching first:

```text
/claude-api cost-optimize
```

After that, run the search from the directory that holds your evaluation:

```text
/claude-api hillclimb
```

Anthropic measured the first lever of `cost-optimize` on tau2-bench retail, using earlier models. The cache breakpoints it produced lowered cost per task, and the pass rate dropped by less than the spread seen between identical runs.